Tuning a Claude API agent often raises two separate questions. One is whether Claude should be in charge of the timing and amount of its own thinking. The other is how far to favor thorough work over economical token use. On models that support the settings, the first is answered by adaptive thinking, `thinking: {type: "adaptive"}`, and the second by the effort parameter, `output_config: {effort: ...}`.